**There's a "Finish setting up" prompt on my design system in Claude. Safe to click?**

Download a copy from standalone Claude Design (claude.ai/design) before you do. "Finish setting up" appears for people who can edit a design system that moved from the standalone version to Claude, and it asks Claude to reorganize the files so you can preview and edit sections. The step is permanent, with no undo, and your own navigation or interactive pages may not come back as they were. Claude can already use the moved design system without this step.